To choose a Claude model for his recipe app, a solo developer pastes a few recipes into each one, skims the ingredient lists that come back, and keeps whichever looks nicest. His favorite changes from day to day.

He needs an eval, which is a set of cases run on every candidate Claude model. Each case has two parts: one input his prompt will see, such as a recipe, and the answer he expects back, such as the correct ingredient list. A person writes that expected answer from the input before any model runs, so he reads each recipe and writes out its list himself first.

He then runs each Claude model on the full set. Every run gets a score for how many cases the model got right, which gives him a number to compare instead of an impression.